**A tool error needs a text message**

When a tool breaks without producing any output, the application still has to write some words for Claude before it reports the error. Empty content isn't permitted in an error result, and neither is content other than text. The Claude API applies this rule to both ways of flagging an error on a `tool_result` block, `is_error: true` and `status: "failed"`. For a test job that died silently, the application can supply its own message:

```json
{
  "type": "tool_result",
  "tool_use_id": "toolu_01",
  "content": "The job exited with no output.",
  "status": "failed"
}
```